A fitness-tracking company wants a Claude agent to rename an API field across its mobile app and its backend, which live in separate GitHub repositories. The developer's current routine is to zip both codebases and upload the archives by hand. He also wonders what to do when the access token gets replaced.

Claude Managed Agents works with GitHub through the `github_repository` resource. Multi-repo mounting is part of that integration, which matches a change that spans two codebases: the app repository and the backend repository can both be mounted. Token rotation, meaning the swap of an old token for a new one, is covered too.

He can drop the zip step and bring the code in through `github_repository`. The exact resource shape, the mounting of several repositories and the rotation procedure are given at `https://platform.claude.com/docs/en/managed-agents/github.md`.